List-price cost figures in `/usage` or the status line early in a Claude Code session can appear even when the organization has delivered its own pricing through server-managed settings. The session's settings fetch hasn't confirmed the payload yet, and one cached value stays inactive until it does, unlike most cached settings, which apply immediately. That value is `modelPricing`.